**What the status cutoffs in growth-pulse are for**

Anthropic's small-business plugin, kept in the GitHub repository anthropics/knowledge-work-plugins, includes a skill called growth-pulse. The skill produces a report, the pulse, and one of its reference files, `thresholds.md`, lists the cutoffs that color each metric green, yellow or red. Five views are covered: channel trend, funnel conversion, campaign return, product performance and customer sentiment.

The numbers are starting points. The file describes them as SMB (small and medium-sized business) defaults that should be tuned to the owner's actual targets. Win rate shows why. By default, a win rate of 20% or higher is green, 10% to 20% is yellow, and anything below 10% is red. The green cutoff carries the label "confirm with owner" because win rates vary enormously from one industry to another. The label has a practical effect: any threshold still marked that way should produce a one-line note at the top of the first pulse, so that the owner knows to correct it.

A color is also not a conclusion. In the file's words, "Thresholds set the status color. They do not write the finding." The cutoffs decide what deserves attention, and the next step is to look for the cause. The file illustrates the difference with win rate. "Win rate is yellow" is given as the unhelpful version. The useful version reads: "Win rate fell to 14% from 22%, and the drop is entirely in leads from the trade show list". That sentence states how large the fall was and traces it to one lead source.